**Is this a typo in my payload or a limit of the model? I asked for thinking off and the Claude API said:**

```text
"thinking.type.disabled" is not supported for this model. Use "thinking.type.adaptive" and to minimize thinking, set "output_config.effort" to "low".
```

It's a property of the model: this 400 message means that the model always thinks. Trying `"between_tools"` instead brings back the same message with that name substituted for `disabled`.

You have two ways forward. Stay on the model, leave `thinking` out of the request and lower effort, for instance with `"output_config": {"effort": "low"}`. Or move to a model that can turn off thinking, such as Claude Opus 5 or Claude Haiku 5.5 with `disabled`, or Claude Sonnet 5.5 with `between_tools`, each at `high` effort or lower.